**I keep mixing up the two "compact" strings for server-side compaction on the Claude API. Which goes where, and how low can the trigger be set?**

The hyphenated string, `compact-2026-01-12`, is the beta name and goes in `betas`. The underscored one, `compact_20260112`, is the `type` of an edit inside `context_management`. That edit has a `trigger` whose type is `input_tokens`, and the API minimum for the trigger's `value` is 50,000.

Set at the minimum, on the tool runner in the `anthropic` Python SDK 1.x, it looks like this:

```python
runner = client.beta.messages.tool_runner(
    ...,
    betas=["compact-2026-01-12"],
    context_management={"edits": [{"type": "compact_20260112", "trigger": {"type": "input_tokens", "value": 50_000}}]},
)
```

A loop that rebuilds `messages` itself must keep the compaction blocks by appending the full `message.content`.